**Only 20 optional params, under the cap of 24, but I get `Schema is too complex for compilation.` Now what?**

*Claude Mythos 5.1, strict search tool.*

Apply the same remedy you'd use at the cap: make parameters `required` wherever you can. In structured outputs on Claude 5.5 and earlier models, Mythos 5.1 included, additional internal limits apply alongside the 24, and each optional parameter roughly doubles a portion of the grammar's state space.

Look first at parameters that always have a reasonable default. Consider requiring them and having Claude write the default explicitly:

```json
{
  "type": "object",
  "properties": {
    "query": { "type": "string" },
    "page_size": { "type": "integer", "description": "Use 10 unless the user asks for another size." }
  },
  "required": ["query", "page_size"],
  "additionalProperties": false
}
```